During testing of a hackathon team-matching site, every tester gets through the Claude login except one, who used her work account. The developer suspects a bug in the request and starts comparing logs.

The request may be fine. Signing in with Claude, a beta feature whose behavior can change, isn't possible for everyone: some people can't approve any sign-in request. One example is a person who belongs only to Claude Enterprise organizations, where one of those organizations has verified the person's email domain. Both conditions hold together in that example.

When a person can't approve a request, the app gets `access_denied` on the redirect, the same error as for someone who declined. The site should say that the sign-in didn't complete, avoid claiming that the tester refused, and present another way to log in so that such participants can still register.